A solo practitioner installs Anthropic's litigation-legal plugin from the claude-for-legal repository and immediately tries to adjust his settings, before answering any setup questions. He is sent back to setup and wonders why.

The `/litigation-legal:customize` skill tells Claude to begin by reading two files, the plugin config and the shared company profile one level up:

```
~/.claude/plugins/config/claude-for-legal/litigation-legal/CLAUDE.md
~/.claude/plugins/config/claude-for-legal/company-profile.md
```

If the plugin config does not exist, or still contains `[PLACEHOLDER]` values, the skill's message is: "You haven't run setup yet. Run `/litigation-legal:cold-start-interview` first — customize is for adjusting a profile you already have."

He has no finished profile, so there is nothing to adjust. He should run `/litigation-legal:cold-start-interview` and return to customize afterward.